# Sample incident review: a chat client that timed out while Claude was thinking

**Scenario.** A team's chat client streams Claude Messages API responses from Claude Sonnet 5.6 with thinking set to `display: "summarized"`. On hard questions, the client closed the connection before any answer appeared.

**What the client assumed.** Its idle timer reset only when a delta contained non-empty text. The team expected summary text to flow steadily during thinking.

**What the API does.** On Claude Sonnet 5.6 and Claude Opus 5.6, summaries don't stream while Claude thinks. A `thinking` block's summary arrives once that thinking has ended, and a block might not get a summary at all. In the meantime, `thinking_delta` events with an empty `thinking` string are the sign of activity.

**Corrections.**

1. Reset the idle timer on empty `thinking_delta` events, treating them as progress.
2. Handle both `display` values. Under `"summarized"`, the `thinking` field of a `thinking_delta` carries a summary of the thinking. Under `"omitted"`, each `thinking` block streams one or more of these events, and every one has an empty string.
3. Stop discarding blocks that have no visible text. With either `display` value, the last delta of a `thinking` block is a `signature_delta`, and its `signature` has to stay with the block.
4. Detect completion from event types instead of from silence.

**Event order used for correction 4.** `message_start` comes first, with a `Message` object whose `content` is empty. Each content block then runs from `content_block_start` through one or more `content_block_delta` events to `content_block_stop`. One or more `message_delta` events report top-level changes to the final `Message`. The stream is finished at `message_stop`.